**Claude pulled some great quotes from the papers in my literature review. It tracks evidence well, so I can paste them straight into my draft, right?**

Not without checking. Claude is very good at tracking evidence, but any quote that is central to your argument should be compared with the original paper before you submit your work. Divide the job this way: let Claude help you find the relevant passages quickly, then open the paper and confirm the exact wording yourself. If your argument rests on one sentence from a clinical trial, for example, read that sentence in the trial's own text before it goes into the final version.